The partner login link hands an Amazon Bedrock zero data retention (ZDR) request for your end customers over to the admin who can accept Anthropic's terms. After requesting access with the AWS CLI, insert the returned `applicationToken` here:

```text
https://portal.anthropic.com/partner-login/aws#applicationToken=<application token>
```

Send the link as a secret, and note that it works for an hour. Along with it, give the admin the AWS account ID, the organization to sign in to, and the instructions for linking the account and accepting the terms.